**The primary working directory and plugins in `.claude/skills/`**

The session's primary working directory decides which `.claude/skills/` Claude Code reads for plugins. For plain skills and commands Claude Code searches parent directories, but for plugins it does not. A plugin stored in `.claude/skills/` at the repository root therefore doesn't load in a session launched from a subdirectory. Start Claude Code from the repository root, or, on v2.1.246 or later, move the session there with `/cd`.